**`query_source` on the Claude Code cost counter**

`query_source` is an attribute of Claude Code's OpenTelemetry metric `claude_code.cost.usage` that gives the category of subsystem that issued a request. Its values are `"main"`, `"subagent"`, `"auxiliary"`, `"plugin_model_complete"`, and `"plugin_model_classify"`. The last two mark requests that a mod makes with `$.model.complete` or `$.model.classify`. Claude Code counts those mod requests from v2.1.324, so totals can step up after an upgrade.